Whether a modified transcript is rejected depends on which model receives it. Sent to Claude Fable 5.1, it may draw a 400 or may not, although changing earlier turns invalidates the thinking blocks under "preserved thinking". Sent to Claude Mythos 5.1 on Foundry, Vertex or the Claude API, it meets enforcement by default. With Claude Mythos 5.2 or Claude Fable 5.2, no account is exempt. The mechanism with this model-by-model scope is the history-editing check.